**Python, `bedrock-mantle`, Claude. How do I tag a request with my end customer's user profile?**

Use the latest `AnthropicBedrockMantle` client from the Python SDK and pass `user_profile_id`:

```python
from anthropic import AnthropicBedrockMantle

client = AnthropicBedrockMantle(aws_region="us-east-1")

message = client.messages.create(
    model="anthropic.claude-opus-5-5",
    max_tokens=1024,
    messages=[{"role": "user", "content": "Hello, Claude"}],
    user_profile_id="uprof_011CZkZCu8hGbp5mYRQgUmz9",
)

print(message)
```

This client targets Claude in Amazon Bedrock (`bedrock-mantle`). It places the ID in the request body as a top-level `user_profile_id` field, so you don't have to build that field by hand. Placement matters because Amazon Bedrock ignores the `anthropic-user-profile-id` header. Replace the sample ID with your customer's, and make sure the AWS account sending the request is already linked to the organization that creates your user profiles.